**Q: I filtered the Compliance API feed on `design_project_sharing_updated`, expecting every access change on our Claude Design projects. A colleague was added to a project yesterday and it isn't there. Is that a bug?**

A: No. In `GET /v1/compliance/activities`, `design_project_sharing_updated` covers only link sharing: who a project's link works for, and what people who open the project through that link are allowed to do. Access given to individual members has its own three types. `design_project_member_added` means a member was granted access, `design_project_member_removed` means that access was revoked, and `design_project_member_role_updated` means a member's role on the project changed. Your colleague's event is under `design_project_member_added`. To see both link settings and per-member access, include all four types in `activity_types[]`.